**How to run strict tool calls safely from a stream**

This procedure applies to Claude API agents that stream responses from Claude Opus 5.6 or Claude Sonnet 5.6 with strict tool use, where `strict: true` holds a tool's input to its schema.

1. **Wait for the end.** Execute nothing until `message_stop` arrives. The final message assembled by an SDK stream helper can close with a `tool_use` block whose input is only partly there.

2. **Gate on the stop reason.** Run tools only if `stop_reason` is `tool_use`. Work from the calls actually present, since even a successful response can contain fewer calls than Claude made.

3. **Drop failed responses whole.** With `stop_reason: "schema_enforcement_failed"`, the output never matched the schema. Its `content` may be empty or its JSON truncated, and none of its tool calls may be executed.

4. **Treat certain `error` events the same way.** On Amazon Bedrock this failure is an `error` event on a stream, or a 400 without streaming. A stream on a message thread also ends with that event if part of the tool call has already been sent. The request was valid, so discard the output and handle it as in step 3.

5. **Audit the Tool Runner (beta).** Older SDK tool runners can execute the incomplete call, so update the SDK. Current releases still run it through `generate_tool_call_response()` in Python or `generateToolResponse()` in TypeScript, and when the turn is added with `pushMessages()` or `setMessagesParams()`. The option `run_tools_eagerly` / `runToolsEagerly` has a separate effect: a complete call can run before the stop.